**How the support-desk plan orders its worklist**

Anthropic's single-agent-loop-kit repository on GitHub includes an example plan, `examples/support-desk/example-run/plan/PLAN.md`. It records an audit, dated 2026-10-08, of a sample support desk built for a made-up retailer. The desk had a router that delegated to specialist subagents, and the plan's worklist lays out how to collapse those subagents into one loop.

The worklist opens with an ordering rule: merges first, then folds, then as-tool changes. A merge joins two subagents, a fold moves a subagent's work into the main agent, and an as-tool change has the main agent call the subagent as a tool. Inside each group the highest traffic goes first, and every change gets one line.

Each line is also a numbered variant: `v1`, `v2` and so on. A variant is compared with the last variant that was kept. When a variant is reverted, it keeps its number and is skipped, so a later change is never measured against something that was undone.

This particular run departed from the default order. The person running the audit asked for the returns fold to go first as `v1`, and the plan notes that the order is therefore the person's. The default would have put the orders+shipping merge first.

Three changes follow the returns fold, each compared with the last kept variant. Variant `v2` folds `orders` and `shipping` together in one change, since both are thin and read-only and have 3 tools in total. Variant `v3` folds `account`. Variant `v4` calls `diagnostics` as a tool with a structured result.